Rafael wrote a small Node script, `server.js`, that exposes his company's deployment tools, and he ships it inside a Claude Code plugin. It is the only server he has, so maintaining a separate config file for it feels like clutter.

He can define it directly in the plugin manifest, `.claude-plugin/plugin.json`. The `mcpServers` key accepts an inline map, which Claude Code uses as MCP (Model Context Protocol) server configs keyed by name:

```json
{
  "name": "deploy-tools",
  "mcpServers": {
    "deploy-api": {
      "command": "node",
      "args": ["${CLAUDE_PLUGIN_ROOT}/server.js"]
    }
  }
}
```

Here `deploy-api` is the server name, and `${CLAUDE_PLUGIN_ROOT}` is one of the variables a plugin can reference. If the plugin also has a `.mcp.json` at its root, Claude Code loads that file first, and this inline `deploy-api` replaces any server of the same name found there.